**Charts and captions for a marketing dashboard**

A newsletter platform is adding an assistant that reads a campaign's numbers, interprets an uploaded chart, and drafts a short recap. Each request has clear boundaries. Users expect solid analysis, and they won't wait long for it.

Claude Sonnet 5.6 is the model to consider starting with when a project needs speed and capability for well-scoped coding, agent, and enterprise workloads. Its example use cases are bug fixes, targeted code generation, data analysis, content creation, visual understanding, and agentic tool use.

The dashboard assistant combines three of those. Reading campaign numbers is data analysis, interpreting the chart is visual understanding, and writing the recap is content creation. The developer therefore starts with Claude Sonnet 5.6 and tests it using the platform's actual prompts and campaign data to see whether it meets the need.